**Q: Some `agent.subagent_stream` spans from Claude for M365 have no parent and their own trace ID. Did we lose data?**

A root span of that type is expected in one case. Normally an `agent.subagent_stream` span, which records a model request such as a visual check, is a child of the `agent.tool_execution` span of the tool call that started it. When several tools are running and the add-in cannot tell which one made the request, the span is emitted as a root span with a trace ID of its own.

PowerPoint has one more rule. With a Claude account sign-in, `delegate_slides` builds several slides at once through slide workers. A worker's requests and visual checks are children of the `delegate_slides` span, not of the worker's own call. This holds on custom OpenTelemetry collectors for Claude Enterprise and direct-provider deployments.